The Archive Federation Issuer endpoint is a beta organization endpoint of the Claude API, called as `POST /v1/organizations/federation_issuers/{federation_issuer_id}/archive`. It archives one federation issuer, which is an external OIDC identity provider that the organization has registered for workload identity federation (WIF). The caller needs an OAuth access token with the `org:admin` scope, because Admin API keys are not accepted. The request fails with HTTP 400 while any live (non-archived) federation rule still references the issuer.